**Memory tool: path traversal protection**

The memory tool on the Claude API has Claude send file paths that your handler, the application code running the operations, acts on. Every path in every command must be validated to prevent directory traversal attacks. A malicious path can begin with `/memories` and still escape the directory, as in this `delete` request:

```json
{
  "command": "delete",
  "path": "/memories/../../secrets.env"
}
```

The `../` segments climb out of the memory directory toward an unrelated file. Validation covers all commands, and for `rename` it applies to both `old_path` and `new_path`.